Catching a renewal or a cancel-by deadline before it passes, getting an escalation to the right approver, and turning a contract review into a summary for business stakeholders are three tasks that sit alongside contract review itself. One plugin in the Claude marketplace lists all three in addition to reviewing vendor agreements, NDAs and SaaS subscriptions against a playbook. Its name is Commercial Legal.